**Getting a connector listing, a dashboard, and paired listings**

An organization that publishes a Claude plugin gets a listing and a dashboard for its connector, plus the ability to pair that listing with the plugin's, by submitting its server to the Claude directory too. This means two submissions for one product. The plugin goes in as a plugin bundle, and the MCP server that the plugin points at goes in as an MCP connector.